**Uploaded a chart image with the Claude Files API in Ruby. Is the source type `"image"` or `"file"`? I keep mixing them up.**

Both words appear, at different levels. The content block's `type` is `"image"`, where a PDF would use `"document"`. The nested `source` stays exactly as it is for documents: `{ type: "file", file_id: file.id }`, with `file` being the object that `client.files.upload` returned.

```ruby
message = client.messages.create(
  model: :"claude-opus-5-6",
  max_tokens: 16000,
  messages: [{
    role: "user",
    content: [
      { type: "image", source: { type: "file", file_id: file.id } },
      { type: "text", text: "Describe this chart." }
    ]
  }]
)
```

Only the outer `type` changes between an image and a document. In the Anthropic Ruby SDK, `client.files` is out of beta, takes no beta header and needs version 1.64.0 or later.